"What has it actually done so far?" asks the producer of a podcast whose show notes are drafted by an agent. The developer wants a small command-line script that she can run now and then to print the session's activity and exit, with no connection left open.

Listing events is the right fit in Claude Managed Agents. A session records its activity as events, and the Anthropic Python SDK can poll them with `client.beta.sessions.events.list`. The returned object carries the events in `data`, and every event has a `type` and an `id`.

```python
import anthropic

client = anthropic.Anthropic()

events = client.beta.sessions.events.list(
    session_id=session.id,
)
for event in events.data:
    print(f"{event.type}: {event.id}")
```

`session.id` is the ID of the show-notes session. The SDK method is preferred over a raw `requests` or `httpx` poll loop, whose read timeouts apply per chunk and don't cap the whole call.